**Will `browser_toolset_20260801` run on Claude Haiku 4.5?**

*I'd like my agent to fill in web forms, and I was hoping to postpone our model upgrade.*

It won't. Claude Haiku 4.5 doesn't support the browser use tool. Claude Haiku 5.5 does, under the identifier `browser_toolset_20260801`, and it is meant for tasks inside webpages such as the one you describe. Between these two models, using it means moving to Claude Haiku 5.5, whose model ID on the Claude API is `claude-haiku-5-5`. Don't confuse it with `computer_toolset_20260801`, which carries the same date but is the toolset Claude Haiku 5.5 uses for computer use.